**Verified developer identity and the iDecide Interactive plugin**

Someone browsing the Claude marketplace who wants to know whether Anthropic has confirmed who is behind a plugin can look at its developer tier. A tier of Verified marks plugins from developers whose identity Anthropic has verified. One plugin that carries this tier is the tool from iDecide Interactive for creating and editing interactive myiDecide presentations, listed as myiDecide Builder.